`ObjectMapper` and `JsonNode`, both imported from `com.fasterxml.jackson.databind`, handle the parsing step in the Claude Java SDK's raw-schema example for structured outputs (Claude responses that conform to a JSON schema). The example first pulls the text of the first text block into a `String`. It then hands that string to `readTree`, which returns a `JsonNode`.

```java
String json = client.messages().create(createParams).content().stream()
    .flatMap(contentBlock -> contentBlock.text().stream())
    .findFirst()
    .orElseThrow()
    .text();

JsonNode contact = new ObjectMapper().readTree(json);
```